Daniel runs a three-person team that built a property-management agent with several subagents. He has put off comparing designs because he assumes he needs hundreds of test cases first, and all he has is a few tests of the maintenance specialist.

The Baseline step of Anthropic's single-agent-loop-kit sets a smaller bar. Comparing agent designs needs one shared end-to-end eval set, meaning tasks that test the whole system and not a single subagent. According to the step, "Ten good tasks is enough to start."

Daniel's tests cover only a part, so they do not supply that set. The step covers his case: if the existing evals do not provide a shared end-to-end set, whether there are none or only ones that test a part, the step builds it with the person.